**Welcome note for an engineer inheriting a Claude Opus 4.7 integration**

You now own the services that call Claude Opus 4.7, so start with two subjects: what the model is called on each platform, and how long it will be around.

A model ID is the string that selects a model in a request. One unprefixed string, `claude-opus-4-7`, covers five of the seven places where this model is offered:

- the Claude API
- Microsoft Foundry
- Claude Platform on AWS
- Claude Models on Google Cloud (Google managed)
- Claude Models on Google Cloud (Anthropic managed)

Amazon Bedrock accounts for the other two, and each has its own spelling. Amazon Bedrock expects `anthropic.claude-opus-4-7`, and Amazon Bedrock (bedrock-runtime) expects `global.anthropic.claude-opus-4-7`. Take care with the AWS entries, because the cloud vendor alone doesn't tell you the ID. Claude Platform on AWS takes the unprefixed form even though both Bedrock variants carry `anthropic.` in theirs.

As for lifespan, Anthropic released Claude Opus 4.7 on April 16, 2026, and lists its status as "Active (legacy)". Our calls still work, since a legacy model in this state remains available. The retirement commitment reads "not sooner than April 16, 2027". Treat that date as the earliest day on which retirement could happen, and don't write it into tickets as a confirmed shutdown.

The Opus line has moved on to Claude Opus 5.6, which is the current Opus model, and Anthropic's advice to Claude Opus 4.7 users is to consider migrating to it. Anthropic publishes a Claude Opus 5.6 migration guide with a part on moving from Claude Opus 4.7. Read it before you propose a schedule for our services.